**Odd thing: in my Claude Code workflow, one agent starts right away and the rest sit idle for a few seconds. Bug?**

That delay is deliberate. When a dynamic workflow fans out several matching agents at once, meaning agents that build the same tools-and-system-prompt prefix, Claude Code lets the first one go and holds the others until its response begins. It then releases the held agents together, so their first requests read the prefix the first agent cached rather than each processing it uncached.

The wait has a ceiling set by `CLAUDE_CODE_WORKFLOW_PREFIX_STAGGER_MS`, in milliseconds. Its default is `5000`, so the hold lasts at most 5 seconds. Setting it to `0` turns the hold off.